Sending a DMCA counter-notice is a sworn statement, and it consents to federal court jurisdiction in the claimant's district. That warning comes from a note that Claude is told to give the reviewer once a §512(g)(3) counter-notice is drafted. The note labels the output a draft for attorney review that is not ready to send, and it says a licensed attorney reviews the text before submission. It is shown only in the chat, and it closes the `--counter` mode of `/ip-legal:takedown`, a skill in the ip-legal plugin of Anthropic's claude-for-legal repository.